`make_options` in `shopping_agent_sdk`, the Agent SDK runtime of the `anthropics/commerce-agents` shopping agent, controls what the Claude Code CLI adds to or changes in a conversation. It stops the CLI from loading any `CLAUDE.md` file above the working directory, which keeps stray context out. It also sets `verbatim_prompts` and switches file mentions off, so user text reaches the model exactly as it was written.